**I'm fairly new to Val Town. A friend told me the skills in its Claude marketplace plugin only deal with HTTP stuff, so I'd be on my own for scheduled jobs or a database. Is that true?**

No, the coverage is wider than that. HTTP vals are one of eight topics that the platform skills in the Val Town plugin address. Scheduled work appears as cron/intervals, and the database topic is SQLite. The remaining five are email, OAuth, React UI, third-party integrations and templates. These platform skills ship in the same plugin as the Val Town MCP server, and the Claude marketplace lists the whole package for building and deploying on Val Town.